**Our fleet is a mix of operating systems. I believe the plain JSON template in Claude Code's MDM examples isn't tied to one of them. Have I got that correct?**

Yes. In the `examples/mdm` directory of the anthropics/claude-code repository, which collects templates for mobile device management (MDM) deployment, `managed-settings.json` is listed for use with any platform. You deploy it to the system config directory. The remaining templates sit under `macos/` or `windows/` and are aimed at Jamf, Iru (Kandji), Intune, Group Policy or MDMs that take a complete profile. Like the others, the JSON file is a community-maintained starting point that may be unsupported or incorrect, and it encodes only the minimal example `permissions.disableBypassPermissionsMode`.